**Component versions and usage data through Claude**

Two recurring project-management needs are seeing which component versions are in place across a fleet and gathering usage data to analyze cost and consumption. Claude can help with both when it is connected to the CircleCI MCP Server, the CircleCI-hosted server on the Claude marketplace. The tools listed for that server include `list_deploy_component_versions` and `download_usage_data`.